The **Advanced** tab of the Keycloak client for a self-hosted Claude Managed Agents deployment needs one addition, a **Custom audience mapping**. The mapping runs from the identity provider that represents the deployment to the issuer URL of the realm itself, for example `https://keycloak.example.com/realms/tickets`. The target is the realm's issuer URL, which is a different value from the deployment's issuer URL entered on the provider.